**Quick reference: cloud sessions and scheduled tasks in Claude Code 2.1.323**

Version 2.1.323 of Claude Code, Anthropic's agentic coding tool, changed several behaviors of cloud sessions, scheduled tasks and Claude Code on the web. Each entry below names a situation and what happens in it.

**Starting a session on a self-hosted environment.** The repository picker for new sessions in Claude Code on the web now includes a No repository option.

**Deleting a cloud session.** The Delete dialog shows a warning when the deletion will pause scheduled tasks that run in that session.

**A scheduled run that cannot start.** When a scheduled task's settings require a sandbox that isn't available where the task runs, the run can't start, and Claude Code on the web now sends a failure notification.

**A hook that rewrites a plan.** In cloud scheduled tasks, a `PostToolUse` hook from your own settings can no longer replace the plan in `ExitPlanMode`'s result.

**The auto-compact override.** In Anthropic-hosted cloud sessions, the environment variable `CLAUDE_AUTOCOMPACT_PCT_OVERRIDE` now has this reach:

| Part of the session | Follows the variable? |
|---|---|
| Main conversation | Yes, still |
| Auto-memory extraction | No |
| `/btw` | No, in some sessions |

**Opening a web session in VS Code.** If Claude Code's sandbox is on in the folder, the VS Code extension no longer switches to the session's branch for you. The dialog explains the reason.